Tide and mooring information for a sailing app comes from several harbor offices, and the list of their sites is messy. One is a numeric server address, one ends in `:443`, one starts with `https://`, and one has accented letters. Saving the agent on Claude Managed Agents returns a 400 `invalid_request_error` such as `allowed_domains.0: IP addresses are not supported...`, which names the list and the zero-based index of the bad entry.

Entries in `allowed_domains` and `blocked_domains` for `web_search` and `web_fetch` are plain hostnames. The cleanup goes like this:

- `https://example.com` and `example.com:443` both become `example.com`, because schemes and ports are not accepted.
- An IP address in any form is rejected, so that entry must be a hostname or be removed.
- A non-ASCII domain is written in its `xn--` Punycode form.

`Example.com/` needs no change, since case does not matter and a single trailing `/` is ignored.